**Post-incident review: long chats slowed down after an "escalate to a bigger model" release**

*What shipped.* A travel-planning assistant on the Claude API gained a router. When a user's message looked complicated, the router sent that one turn to a larger Claude model and returned to the smaller model afterward.

*What users saw.* Long conversations paused noticeably at the turns where the router switched.

*Cause.* The prompt cache lets a request reuse a prefix of the conversation that was already processed. Switching models inside one conversation starts that cache over, so each hop sent the history as uncached input, and every uncached input token adds to time to first token. The switch had a second cost: for many pairs of Claude models, the thinking that the earlier model produced is dropped when another model takes over.

*Corrective actions.*

1. The model is now fixed when a conversation opens. The quick-lookup entry point and the itinerary-building entry point still run different models, which is fine because they are separate kinds of traffic.
2. Difficulty inside a conversation is now handled with effort, the setting that governs how many tokens the model spends. The per-message form of effort changes the level between user turns and keeps the cached prefix, so only demanding turns get the higher level. The team checked that form's restrictions, and when a change takes effect, before adopting it.
3. The router's classifier was kept to flag hard turns, with its costs now on the books. Its wait delays the turns that it inspects, and its wrong calls count in the eval results. Where the app already knows the task type, such as the "rebuild my itinerary" button, that signal replaces the classifier.